**The `at` attribute of a level-3 `doc-claim` in html-plan**

`at="path:line"` is an attribute for level-3 `doc-claim` elements in the html-plan plugin, the claims that answer "Where?" and show the code. It ties the claim to a call row: a tap on the row that has the same `@ path:line` opens this claim. When the claim has no `<p>`, the file name becomes the claim.

```html
<doc-claim at="web/src/api/scheduled.ts:9">…</doc-claim>
```

That claim matches the call row below.

```
+     POST /api/scheduled                      @ web/src/api/scheduled.ts:9
```